**To see what Claude can really do, should I quiz it on a subject I've never studied?**

Do the opposite. The "Testing the edges" exercise in Claude Academy's AI Fluency for K-12 Educators course asks you to pick a topic you know cold, because only then can you verify the answers and spot an error instantly. Open a chat with Claude and run three quick tests, jotting notes as you go: one for versatility, one for hallucination (made-up details), and one for knowledge cutoff plus reasoning. The goal is a firsthand gut check of what AI does well and where it falls down, and an unfamiliar subject would leave you unable to judge either.